**`download_pdf` and `ThreadPoolExecutor` in the Haiku sub-agent recipe**

`download_pdf(url, folder)` is the Python function that fetches each earnings PDF in the Claude Cookbook recipe "Using Haiku as a sub-agent." It calls `requests.get(url, timeout=60)`, saves the file and returns its path when the status code is 200, and returns `None` for any other status. `ThreadPoolExecutor` runs the function over all URLs concurrently, and a list comprehension then drops the `None` entries from `pdf_paths`.

```python
with ThreadPoolExecutor() as executor:
    pdf_paths = list(executor.map(download_pdf, pdf_urls, [folder] * len(pdf_urls)))

pdf_paths = [path for path in pdf_paths if path is not None]
```